Posting a customer's onboarding link in a channel that several of your customers can read is a mistake when the link leads to Anthropic's Verification Portal, since whoever has the URL can use it until its expiry time. Sending it to just any contact at the right customer also falls short, because linking a user profile (the Claude Platform record that identifies an end customer) is limited to admins and owners of their Anthropic organization. Hand this URL, called an enrollment link, to an admin or owner at the intended customer and to nobody else.